Routine upkeep of an MCP tunnel stack on Claude Platform (research preview) covers credentials and images. For credentials, rotate the server certificate and the tunnel token on a regular schedule, and rotate them immediately if compromise is suspected. For images, follow new proxy releases so that the deployment stays updated, and pin each image by its SHA-256 digest.